Someone who wants to edit a video, get a transcript or summary, cut clips and highlights, make Shorts and Reels, add subtitles or search inside footage from Claude can find a plugin for those tasks in the Claude marketplace. It is called VideoDB. According to its marketplace listing, VideoDB's hosted AI models are what supply three kinds of output: the answers, the summaries and the translations.